**Q: As I understand it, Claude Code 2.1.332 always emits a telemetry event for whatever Claude sends through SendUserMessage. Correct?**

Not always. Claude Code 2.1.332 added an OpenTelemetry event named `assistant_response` for text that Claude sends through SendUserMessage or through Cowork's message tool, but it is emitted only when response logging is on. The environment setting for response logging is `OTEL_LOG_ASSISTANT_RESPONSES=1`.

A related change in the same release affects the `tool_input` field: unless response logging is on, it shows only the length of text sent through SendUserMessage or Cowork's message tool.